**Q: We run on Claude Platform on AWS and our EFS application was approved, yet I don't know when the data retention exemption kicks in. What's the condition?**

It takes effect for an eligible organization once that organization is set to internal use. This holds for companies approved through the Enterprise Frontier Safeguards (EFS, in beta) application on Claude Platform on AWS and on Claude Models on Google Cloud (Anthropic managed). The Verification Portal doesn't ask about use on those platforms, so have your account team or support set it.

The exemption allows supported Covered Models, the models that require data retention, under Legacy zero data retention (Legacy ZDR). The organization must already have Legacy ZDR, because the exemption doesn't turn it on, and it must not have HIPAA readiness turned on.